`APIStatusError` subclasses in the Claude API SDKs, the exceptions raised for non-2xx HTTP responses, support two classification schemes. The first uses the HTTP status code, such as 529. The second uses the API error type string, such as `"overloaded_error"`, which every subclass exposes. That string is read through `.type` in Python, TypeScript, Ruby and PHP, through `.errorType()` in Java, and through `.Type()` in Go. A handler can pick whichever key suits its logic.